A paralegal has written careful instructions for formatting case summaries, and her one-line label for them says only "Helpful notes." She wants the agent to pick up those instructions when a summary is requested. In Agent Skills, folders of instructions that agents load on demand, the part to fix is the `description` field in the YAML frontmatter of SKILL.md.

The agent matches requests against the description, so the description must say both what the skill does and when to use it. Her label does neither. The format rules are short: the field must be non-empty, it has a maximum of 1,024 characters, and it can't contain XML tags. Within those limits, she can state that the skill formats case summaries and should be used when someone asks for one.